`ccr_agent_slack_binding_created` and `ccr_agent_slack_binding_deleted` are Claude Compliance API activity types for a Claude Code agent being assigned to a Slack channel or workspace as its dedicated agent, and for that assignment being removed. A second pair in the GET `/v1/compliance/activities` feed concerns extra reach. `ccr_agent_slack_access_scope_created` means the agent was granted access to read or write in an additional Slack channel beyond its assigned one, and `ccr_agent_slack_access_scope_deleted` means that additional access was revoked.